**Two config files compared: plugin config and shared profile in ip-legal**

`/ip-legal:customize` is a skill of the IP Counsel plugin (ip-legal) in Anthropic's claude-for-legal repository. It changes a user's IP practice profile, and it tells Claude to read two files before anything else. They differ in location, content and reach.

**The plugin config**

```
~/.claude/plugins/config/claude-for-legal/ip-legal/CLAUDE.md
```

This file decides whether customization can proceed. If it is missing, or if `[PLACEHOLDER]` values remain in it, Claude is told to stop and say: "You haven't run setup yet. Run `/ip-legal:cold-start-interview` first — customize is for adjusting a profile you already have." The cold-start interview is the setup step that writes the profile.

**The shared company profile**

```
~/.claude/plugins/config/claude-for-legal/company-profile.md
```

Sitting one directory level above the plugin config, this file receives changes to company name, industry, jurisdictions, practice setting and stage. When one of those changes, the skill has Claude write it here and add a note: "This change affects all 12 plugins — any plugin that reads your jurisdiction footprint now sees [new value]."

**Telling the cases apart**

Among the groups that the skill lists, only Company / who you are is marked as shared across all 12 plugins. Workflow and Integrations carry no such mark. Workflow covers matter workspaces (matter IDs, family IDs), the docket feed and the invention intake form. Integrations covers the status and fallbacks of the patent docket system, trademark office connectors, Slack and document storage. A new jurisdiction thus goes to `company-profile.md` with the 12-plugin note, while a change to the invention intake form is not among the shared-profile changes.